For the browser use tool on Claude Platform, zero data retention (ZDR) and HIPAA are separate statuses with different values. The tool, which lets Claude work with webpages in a browser that your application runs, is Eligible for ZDR, with restrictions that apply to Covered Models. Its HIPAA status is Not eligible. ZDR eligibility does not carry over into HIPAA eligibility, so each status has to be read on its own.